**How a tag key and a tag value are treated differently**

A project tag pairs a key, such as `cost_code`, with a value, such as `CC-4410`. The Usage and Cost Analytics API uses tags on both its usage endpoint and its cost endpoint, in beta with the header `analytics-usage-cost-2026-08-24`. A report can return one row for each value of a tag or keep only usage with a given value, just as it can return one row per project or keep only named projects. The two halves of a tag follow separate rules.

**Matching.** Case is ignored for a key in a report request, so `COST_CODE` and `cost_code` reach the same tag. A value has to match letter for letter, including case.

**Output.** A row echoes the key's stored spelling, not the request's. Programs that pull a tag value from a row therefore need the stored key. Holders of an Enterprise Admin API key with the `read:project_tags` scope can list the keys in exactly that spelling.

**Unknown keys.** When a filter names a key that the organization hasn't created, the outcome depends on the entry. Any value matches nothing. An empty entry, which means "no value for this tag", matches all usage.

**Encoding.** In a hand-written URL, a key needs `+` and `=` encoded. A value needs encoding if it has spaces or other special characters, `+` and `&` among them. The value `North + East` becomes:

```
tags[claude_project][region][]=North%20%2B%20East
```

cURL also needs its `-g` option to send those brackets as written. Skip manual encoding with the SDK or the `ant` CLI, which handle it for keys and values alike.